A pottery supply store has picked an effort level for each of its two Claude Opus 5.6 assistants, but neither is quite right. The glaze-chemistry helper still reasons too little, and the order-status helper still reasons too much.

When adaptive thinking (Claude's per-request choice of whether to think) is still off at the chosen effort, a line in the system prompt steers it on every turn. The glaze helper gets the line that asks for more:

```text
This task involves multistep reasoning. Think carefully before responding.
```

The order helper gets the line that asks for less:

```text
Thinking adds latency and should only be used when it will meaningfully improve answer quality, typically for problems that require multistep reasoning. When in doubt, respond directly.
```

Asking for less thinking can lower quality on tasks that need it, so the developer compares the same requests with and without each line before shipping.